The identity team at a game studio sent Dario a client ID and two endpoint addresses, one for authorization and one for tokens. They sent no issuer URL, and he wonders whether he has enough to let developers log in to the studio's LLM gateway with work accounts.

He does. Claude Code's managed `inferenceIdpOidc` setting (v2.1.347 or later) always requires the string `clientId`, the client ID that the identity provider issued. The string `issuer`, the provider's issuer URL, is required too, unless both `authorizationUrl` and `tokenUrl` are set. Those hold the authorization endpoint and the token endpoint:

```json
{
  "inferenceIdpOidc": {
    "clientId": "YOUR_CLIENT_ID",
    "authorizationUrl": "https://idp.example.com/authorize",
    "tokenUrl": "https://idp.example.com/token"
  }
}
```

If Dario had only one of the two endpoints, `issuer` would still be required.